When a surveying company's mapping assistant dies on a failed request, terrain jobs keep consuming compute, and maps that had already finished are missing from the chat history. The developer wants a shutdown step that leaves things tidy.

Anthropic's tutorial for an async tool loop on the Claude Messages API ends with such a step. Async tools let a slow call run in the background: Claude gets a running result first and the final result later. Whenever the loop stops, even after a failed request or an error during a wait, the last part of the program does two things:

1. It adds to `messages` the final results that the loop didn't send.
2. It stops the work of each running call and ends that call with a `failed` result in `messages`.

For the surveyors, finished maps get recorded and unfinished jobs get closed. This step sends no request.